An Azure subscription link is the Microsoft Azure kind of linked cloud account, which proves to Anthropic that your organization administers the subscription so that its approved programs can apply there. It covers one platform, Claude in Microsoft Foundry. One case takes a different route: if your own customers use Claude through your product on Claude in Microsoft Foundry, don't link the subscription yourself, because your Anthropic account team links your Foundry organization.